During code review, Sofia notices that a junior developer defined one list of four role names and uses it both to validate outgoing requests and to parse the membership records that come back from the Claude API.

Two lists are needed. Create Workspace Member (`POST /v1/organizations/workspaces/{workspace_id}/members`) adds a user to a Workspace, and its request field `workspace_role` has the type `NoBillingWorkspaceRole`, which excludes `workspace_billing`. The `WorkspaceMember` object that the endpoint returns also has a `workspace_role` field, but its type is `WorkspaceRole`, with five possible values:

- `"workspace_admin"`
- `"workspace_billing"`
- `"workspace_developer"`
- `"workspace_restricted_developer"`
- `"workspace_user"`

Sofia asks for a parser that accepts all five values, so that it matches the `WorkspaceMember` type, while the request validator keeps rejecting `workspace_billing`, since that role cannot be assigned through Create Workspace Member.